Lucía's company reaches Claude through its AWS account, and she needs to look up the published versions of Anthropic's list using AWS credentials.

On Claude Platform on AWS, the beta List Eligibility Lists endpoint (only for platforms Anthropic has approved for it) has a regional AWS address, and requests are signed with SigV4, AWS's request-signing scheme:

```bash
curl -G https://aws-external-anthropic.$AWS_REGION.api.aws/v1/user_profiles/eligibility_lists \
    -H 'anthropic-version: 2026-10-21' \
    -H 'anthropic-beta: platform-efs-attestation-2026-11-05' \
    --aws-sigv4 "aws:amz:$AWS_REGION:aws-external-anthropic" \
    --user "$AWS_ACCESS_KEY_ID:$AWS_SECRET_ACCESS_KEY" \
    -H "x-amz-security-token: $AWS_SESSION_TOKEN" \
    -H "anthropic-workspace-id: $ANTHROPIC_AWS_WORKSPACE_ID" \
    -d 'policy=policy'
```

The `--aws-sigv4` and `--user` options sign the call with her access key pair. Her session token goes in `x-amz-security-token` and her workspace in `anthropic-workspace-id`, next to the `anthropic-version` and `anthropic-beta` headers. She replaces the placeholder `policy` value with the key that names her eligibility list.